Willow, WithWings, Wiz, Zenity, and Zscaler are among the platforms that offer integrations built on the Claude Compliance API. These integrations let a team monitor Claude activity within the security tools it already uses. The Compliance API is available to Claude Enterprise plans and Claude Platform customers. For Claude Enterprise, setup starts with the Primary Owner enabling the API, continues with creating an access key, and ends with connecting the instance to the chosen platform.